**Working with an approval check from the pull request**

A developer whose GitHub pull request is waiting on approvals can read the check's title to see what is missing and Claude's comment to see the reasons. Beyond reading, the developer can work with the feature on the pull request itself through comment commands. These commands belong to Claude Approvals, the policy-driven check that reports who still has to approve, available in public beta to Claude organizations on Team and Enterprise plans through Claude Ship.